**Reading storage warnings and failures for CMA sandboxes**

A warning that an emptyDir backs `/workspace` and that a suspend discards it appears on the direct path when the SandboxTemplate has no `workspace` volume and no workspace claim size is configured. Configure a size, and the requirement becomes an existing StorageClass for that claim, or a cluster default. The claim path demands the same existence for the class of every volume claim template. In both cases `Retain` only warns. These results come from the storage check in the preflight of `cma-dispatcher`, the Kubernetes dispatcher for CMA sessions.